To moderate listings on a secondhand bicycle marketplace, one developer wrote a keyword check that guesses whether a listing is tricky and, if so, adds "reason carefully first" to the prompt. The check misfires often and needs constant edits.

Claude Haiku 5.5 (`claude-haiku-5-5`) already makes that decision through adaptive thinking, a mode in which the model determines when and how much to think. Adaptive thinking is on by default for Claude Haiku 5.5, so the developer has nothing to switch on and can delete the keyword check.

What the developer controls is depth, using the `effort` parameter. Its default for Claude Haiku 5.5 on the Claude API is `medium`. Thinking effort also affects latency, so the developer should time sample listings after changing it. The manual `budget_tokens` mode, called extended thinking, belongs to earlier models.